**Q: I saw something called Chronograph LP in the Claude marketplace. What is it, and who is it for?**

Chronograph LP is a plugin listed in the Claude marketplace that provides portfolio monitoring and analytics for private capital LP teams. LP stands for limited partner, meaning the investor in a fund, as opposed to the GP, the fund manager. The listing names four areas of work: cashflow forecasting, commitment pacing, look-through exposure scans and GP-meeting prep. All four run against your own Chronograph data. The intended user is on the investor side of the relationship, in a team that monitors a portfolio of private capital funds.